A support bot for a camera retailer falls back to a different Claude model whenever a question seems simple, and it trims its tool list to the few tools that look relevant. With prompt caching on, each of these moves leaves nothing to read from cache.

These are the only two kinds of change that force a full rebuild on every Claude model. One is switching the model. The other is adding, removing or reordering the top-level tool definitions, which render first, ahead of system and messages. Both wipe the tools, system and messages tiers together.

Keep one model and one fixed, consistently ordered `tools` list for a conversation. To steer tool use per request, change `tool_choice`, which preserves the tools and system caches. `thinking` or `effort` changes can also reach those two tiers, but only on some models.